An instructional designer at a K-12 district compares a second-grade worksheet with a tenth-grade one and notices that the younger students get much more room to write, though no height was set on either page.

That follows from the `answer_box` block in `lesson.json`, the file where the `k12-lesson-plan-creation` skill (anthropics/k12-teacher-skills) records a lesson's content. An `answer_box` is writing space after a task. When it has no `height_pt`, it sizes itself to the grade band: about 200pt for K-2, about 150pt for grades 3-5, about 130pt for 6-8 and about 115pt for 9-12. So this bare block is taller in grade 2 than in grade 10:

```json
{"type": "answer_box"}
```

The self-sizing applies only when `height_pt` is absent. A task that students answer in a `fill_table` (a grid they write into) or on a `number_line` already has its writing surface.